A backend developer has been asked to supply the credential that lets users into a custom Zoom video session for a language-exchange app. A frontend colleague suggests building it in the browser to save a request. She wants to know where it should be made and what to check in it.

That credential is a JWT, the token used to join a Zoom Video SDK session. The Video SDK runbook in the partner-built Zoom plugin, from Anthropic's `knowledge-work-plugins` repository, says the JWT must be generated server-side, so the browser idea is out.

The runbook lists five claims to validate in the token: `app_key`, `role_type`, `tpc`, `iat` and `exp`. It adds a rule for `tpc`, the topic claim: its value has to match the topic that clients join with. The runbook attributes join auth errors to a claims mismatch or an expired token.